**Q: My per-round table for `/claude-api hillclimb` has round, change, train, test. A colleague says it's incomplete and also too busy. Both?**

Both can be true. The final report on tuning a Claude-powered app against an eval has one row per round, with the round, a one-line description of the change, the train score and the test score. What yours lacks is the guardrail columns, the metrics tracked alongside the target score, each shown with its ratio to baseline.

The busyness is fixed by filtering for noise. Flag only the deltas that clear noise, and grey out or suppress the ones that don't. A reader scanning the table then lands on what actually moved.